A pull request against a part of the Model Context Protocol (MCP) project that lacks its own dedicated maintainers, documentation being one example, goes through the standard contribution guidelines. Maintainers review it, and when the change is significant they pass it up for a higher level of review. That review, like the responsibility for such components in general, belongs to the Core Maintainers, who steer the MCP specification and the project's direction.